The curl example for the Claude API's List Compliance Group Members endpoint authenticates with a bearer token, sent in the `Authorization` header:

```bash
curl https://api.anthropic.com/v1/compliance/groups/$GROUP_ID/members \
    -H 'anthropic-version: 2026-10-21' \
    -H "Authorization: Bearer $ANTHROPIC_COMPLIANCE_API_KEY"
```

The shell variable `$GROUP_ID` supplies the group's ID in the path, and `$ANTHROPIC_COMPLIANCE_API_KEY` supplies the token. The other header sets `anthropic-version` to `2026-10-21`.